Suspicion alone is enough reason to revoke a Claude API key right away, since whoever obtains and uses it incurs charges on the owner's behalf. Revocation happens in the Claude Console. After logging in, go to the API keys page at platform.claude.com/settings/keys and find the affected key. The three horizontal dots beside it open a menu, and the item to choose there is "Delete API key."